**Overview: The Code of Conduct for Claude for Financial Advisors**

Claude for Financial Advisors is an Anthropic plugin that gives financial advisors ready-to-run workflows for Claude Cowork. Its public GitHub repository, anthropics/claude-for-financial-advisors, includes a file named CODE_OF_CONDUCT.md that sets out how people should treat one another when they take part in the project.

The document opens with a commitment. The project pledges to provide a welcoming and respectful environment for everyone who participates, regardless of age, body size, disability, ethnicity, gender identity and expression, level of experience, nationality, personal appearance, race, religion, or sexual identity and orientation. Level of experience appears in that list alongside personal characteristics, so a newcomer is covered by the same commitment as a seasoned contributor.

Five expectations give the commitment practical shape. Participants are asked to use welcoming and inclusive language, to respect viewpoints and experiences that differ from their own, to accept constructive criticism gracefully, to focus on what is best for the community and the project, and to show empathy toward other community members.

The text is not original to this repository. Its attribution line states that it is adapted from the Contributor Covenant, version 2.1.